**Worked example: finding a missing `computer-use` server on an Enterprise plan**

Priya develops a macOS menu bar app and wants Claude to launch each build and click through its controls. That calls for computer use, which the Claude Code CLI provides as a built-in MCP server named `computer-use`. Her company is on an Enterprise plan, where the feature is in public beta. She runs `/mcp`, and the server isn't listed.

She begins by verifying that feature-flag fetching is on, and it is. Next come the general conditions: operating system, plan, authentication method and session type. Her Mac runs macOS 15, which clears the macOS 14 minimum. The `/status` command confirms her subscription. She's authenticated through claude.ai, and she started the session without `-p`, so it's interactive.

Two conditions specific to Team and Enterprise remain. The first is the version:

```bash
claude --version
```

The output shows a release older than v2.1.336, the minimum for these plans, so she updates Claude Code. `/mcp` still has no `computer-use` entry afterward.

That leaves organization approval, since an Owner must turn on computer use for the organization. Priya asks an Owner to confirm that she has access. The Owner finds that the feature is off and turns it on.

Priya starts a new session and runs `/mcp`, but the server is still missing. The next step in that situation is to start another session, and this time `computer-use` appears. Because it's off by default, she enables it there.